The Workspace Limited Developer role on Claude Platform restricts only what a member can do in the Claude Console interface, for example opening Claude Managed Agents sessions. The restrictions help keep members from seeing session content by accident and are not a security control. Using an API key or `ant auth login`, a member in this role has access identical to a Workspace Developer's.